The ad-manager skill's Change Playbook, in Anthropic's small-business plugin, gives two triggers for decreasing an ad budget: cost per result is 40%+ worse than the trailing average, or frequency (repeat views per person) is above 4 while CTR (click-through rate) is falling. It also says when to do nothing. A campaign under the minimum volumes in the skill's `diagnostics.md` file should be left alone, and the playbook adds, "Most weeks, the right answer is no change."